`anthropic-organization-id` and `anthropic-workspace-id` are two headers that the Claude API includes in its responses. The first gives the ID of the organization that the request's credential belongs to. The second gives the ID of the workspace that the credential resolved to, for example:

```
anthropic-workspace-id: wrkspc_01AbCdEfGhJkLmNpQrStUvWx
```

The `anthropic-workspace-id` response header appears even if that workspace is the organization's default workspace.